About every two months, a team of roughly 50 engineers had been shipping a new major version of its product. When Anthropic wrote its customer story about the company, planning for 4.0 was already under way and 3.0 was the latest release. The product on that schedule was AI Workspace, made by Genspark, whose Super Agent uses Claude to coordinate more than 150 specialized tools.